**Doesn't the input schema tell Claude enough? Our custom tools have descriptions like "Search orders."**

Expand them. For custom tools in Claude Managed Agents (beta), an extremely detailed description is by far the most important factor in tool performance, because more context helps Claude determine when and how to use a tool. Target three to four sentences per tool, and go longer when the tool is complex. Each description should state:

- what the tool does
- when to use it and when not to
- what every parameter means and how it changes the tool's behavior
- important caveats or limitations

For your order search, that means saying what it searches, which requests call for it and which don't, how each parameter shapes the results, and where it falls short.